Marcus is writing the script that runs his HR assistant's test tasks, and he needs to know where results should land so that before and after runs can be compared.

In Anthropic's single-agent-loop-kit, the eval runner takes a variant name and writes one JSON row per task and rep (one repeated run of a task) to this path:

```
.claude/hillclimb/<flow>/<variant>/results.jsonl
```

`<flow>` is any short name for the eval, and that folder is the "flow dir" that `compare.py` takes. The variant names the run; the unchanged system, for instance, is run as `baseline`.

The layout is shared between tools. `/claude-api build-eval` writes it, and `scripts/compare.py` and `/claude-api hillclimb` read it. If Marcus's runner writes rows there, both readers can use his results.